Clay's listing in the Claude marketplace illustrates its use with one sample request: "Find VP-level finance leaders at Okta who joined in the last 6 months," typed to Claude. That request specifies a seniority level, a job function, a company and a window for when the people joined. The listing says that Clay will return the results directly in the user's Claude chat.